**Finding out which Claude Code settings were rejected, and why**

Continuing past a broken-settings report in Claude Code leaves two questions: which files have problems, and what exactly is wrong in them. For the first, type `/status` inside the session to see the affected files. For the second, you need a list of the rejected settings entries with the details of every error. That list comes from a terminal command:

```bash
claude doctor
```